**Connecting Claude to an in-house system**

*We run a proprietary internal tool that obviously isn't among Claude's ready-made integrations. What are our options?*

You can build the integration yourself, and there are two routes for proprietary or specialized tools. The first is a custom connector: you develop and deploy a Remote MCP server, the same web-based architecture that Claude's pre-built web connectors use. The second is a desktop extension, an installable package that you build with MCPB tooling. The short version is Remote MCP server for a web-based custom connector, and MCPB for an installable desktop extension. For popular tools such as Google Drive, GitHub or Microsoft 365, a pre-built connector already exists, so custom work is for the systems that list doesn't cover.